Delivering a finished agent answer back to Linear takes three steps in the Linear × Claude Managed Agents quickstart: fetch the session with `sessions.retrieve`, read its metadata, and post the reply through `createAgentActivity`. What sets those steps off is the `session.status_idled` event, received at `/managed-agents/webhook`. Unwrapping the event with `beta.webhooks.unwrap`, filtering on metadata and posting the reply all happen in `src/managed-agents-webhook.ts`.